Plan to retain your Amazon S3 bucket, along with Anthropic's access, if any workspace has ever used it as customer-owned storage in the Enterprise Frontier Safeguards (EFS) beta on one particular platform. After workspaces leave the bucket, its status remains **Draining**, since the storage destination can't be deleted following its first use. The platform with this restriction is Claude Platform on AWS.